# How to Declare the Wait Tool in a Claude API Request

With async tools, your application answers a slow custom tool call right away with `status: "running"` and sends the real output later. The wait tool is how Claude holds for that output. These steps assume a model that supports async tools and a tool loop that you wrote.

1. **Add the fixed fields.** The entry goes in `tools`. Its `type` is always `wait_20261101` and its `name` is always `wait`. Those two fields make a complete entry:

   ```json
   { "type": "wait_20261101", "name": "wait" }
   ```

2. **Choose a limit if you want one.** `max_wait_seconds` is optional and states the longest that a single wait can last. Give it an integer number of seconds from `1` to `86400`. The API passes the value to Claude without enforcing it, so your code applies the limit.

   ```json
   { "type": "wait_20261101", "name": "wait", "max_wait_seconds": 600 }
   ```

3. **Add `cache_control` if needed.** It is also optional and behaves as it does on any other tool.

4. **Leave room in the context window.** Once the wait tool is declared, the API might put a short paragraph into the system prompt. It takes up some context, although it doesn't count toward input tokens.

5. **Answer wait calls with final results.** A call to the wait tool can't itself be async, so don't mark its result as `running`.

You can skip the wait tool for a call whose first result already ends it. Any tool that your application runs may return `completed` or `failed` in the `status` of its first result, and such a call doesn't need the wait tool.